**Environment worker: the work cycle**

An environment worker is a process you run on your infrastructure to serve a `self_hosted` environment, which is a work queue in Claude Managed Agents (beta). Its cycle has three stages:

1. Anthropic enqueues a work item when you create a session targeting the environment.
2. The worker claims the item, then downloads the agent's skills and the session's memory stores.
3. For every tool call Claude requests, the worker executes it locally and posts the result back.

Claude stays on Anthropic's side throughout. Anthropic also stores the skills and memory stores, and your sandbox has only a copy for that session.